# Code review: parsing `org_hipaa_full_configuration_enabled`

This Python function reads one parsed activity from the Compliance API feed (`GET /v1/compliance/activities`). The activity type records that the unified HIPAA configuration was enabled for an organization.

```python
def summarize(activity):
    return {
        "by_admin": activity["reason"] != "enabled_by_anthropic",
        "ack": activity["acknowledgement_version_label"],
        "baa": activity["baa_version_label"],
        "baa_hash": activity["baa_content_hash"],
        "guide_hash": activity["setup_guide_content_hash"],
    }
```

**`by_admin` is too generous.** `reason` has three values. `"admin_opt_in"` means that an administrator of the organization enabled the configuration, and `"enabled_by_anthropic"` means that Anthropic enabled it for the organization. The inequality counts the third value, `"unspecified"`, as an administrator's action.

**`acknowledgement_version_label` is optional.** It labels the version of the acknowledgement text that the administrator saw and agreed to. When Anthropic enabled the configuration the field is absent, so indexing it can raise `KeyError`.

**Both BAA fields can be missing.** `baa_version_label` (for example "2026-05-06") and `baa_content_hash` (a SHA-256 digest in hex) identify the Business Associate Agreement that the administrator accepted. Neither is present if no agreement was accepted at that step. Enablement by Anthropic is one example of that case, so test the fields themselves and do not infer their presence from `reason`.

**`setup_guide_content_hash` comes from another type.** It belongs to `org_hipaa_self_serve_enabled`, where it is the hex SHA-256 digest of the HIPAA setup guide that was current at enablement. That type also has its own `baa_content_hash` and `baa_version_label` for the accepted agreement, which makes the two shapes easy to confuse.

The revised version:

```python
def summarize(activity):
    return {
        "by_admin": activity["reason"] == "admin_opt_in",
        "ack": activity.get("acknowledgement_version_label"),
        "baa": activity.get("baa_version_label"),
        "baa_hash": activity.get("baa_content_hash"),
    }
```